A service that has no API spec can have one generated from its code, using ripwire, by the Swagger Contract Testing plugin from the Claude marketplace. If the service is event-driven and needs an AsyncAPI 3.x spec in YAML, the skill that builds it from the service codebase is asyncapi-generator. If an OpenAPI 3.x spec in YAML is needed from a provider codebase, the matching skill is oas-generator.